Customer-owned storage and customer-managed keys both come with lasting effects in an Enterprise Frontier Safeguards (EFS) workspace on Claude Platform. After an organization attaches its bucket to the workspace, no other Anthropic organization can use that bucket for customer-owned storage. A customer-managed key is optional, but attaching one to the workspace is permanent, so the choice of key should be settled beforehand.